Before people can sign in to two of the connectors included in Anthropic's sales plugin, an admin must enable them in Claude. This step happens at the organization level and applies to Microsoft 365 and Salesforce, with the Salesforce case also involving setup of the organization's own Salesforce app. After the connection is made, the skills treat each one like any other tool of its category, such as CRM in the case of Salesforce.